`environment_id=env_...` attaches a Claude Managed Agents session to a self-hosted environment exactly as it would to a cloud environment. The differences of self-hosting (`config.type: "self_hosted"`, with tools running on your infrastructure) lie elsewhere. You generate an environment key in the Console, and you run a worker yourself. The primary path for the worker is `EnvironmentWorker.run()` in the SDK, and the CLI offers `ant beta:worker poll`.